Farah has just updated Claude Code on the VM that hosts her newsroom's proxy. She wants the new proxy build on disk before she restarts anything, and she worries that fetching it will swap out the one serving sessions right now.

The `download` subcommand of Claude Code's self-hosted Agent Proxy fits this step. It fetches the proxy version that the new Claude Code pins. Farah runs it from her own login as the proxy's account, using the account and path from the proxy's systemd unit:

```bash
sudo -u agent-proxy -H /var/lib/agent-proxy/.local/bin/claude self-hosted-agent-proxy download --key-file /etc/agent-proxy/agent-proxy-key
```

The command prints `downloaded` or `already cached:`. It takes the same key file and corporate egress proxy settings as the `doctor` check. Fetching doesn't switch anything over, because the running proxy keeps its version until it restarts.